# Office hours: asking a computer toolset to do more than it allows

These questions came from developers using `computer_toolset_20260801` or `browser_toolset_20260801` on the Claude Messages API. Each is a client toolset, one `tools` entry that stands for a fixed set of member tools.

*"Can I label the entry so it reads better in logs?"*
The entry takes no `name`. Its dated `type` determines the member names, and additional members come only with a new dated `type`. Beyond `type`, you may set `configs`, `cache_control` and `allowed_callers`.

*"Can sandbox code call the members?"*
No. `allowed_callers` accepts `["direct"]` only. Listing a code execution caller, which is how programmatic tool calling is enabled, returns an `invalid_request_error`.

*"What about strict validation or sample inputs?"*
Both `strict: true` and `input_examples` are rejected on a toolset entry with that error.

*"I want every session to begin with `screenshot`."*
`tool_choice` can't express that. Type `tool` pointing at a member, or at the toolset, is an `invalid_request_error`. Choose among `auto`, `any` and `none`.

*"Can I watch member arguments stream in piece by piece?"*
Each member's `input` is delivered whole, in a single `input_json_delta`. The `fine-grained-tool-streaming-2025-05-14` beta header makes the request fail.

*"Would these limits differ in Claude Managed Agents?"*
The toolsets aren't currently offered there as agent tools, since they are Messages API tools. Managed Agents has a built-in agent toolset of its own, along with MCP toolsets and custom tools.